The knowledge-synthesis skill of Anthropic's enterprise-search plugin sets out four instructions for merging cross-source duplicates, which are results from different tools that carry the same information. Claude is told to combine the duplicates into a single narrative item and to cite every source where the information appeared. It is also told to use the most complete version as the primary text and to add the unique details that each source contributes.